Guidance for a defect investigation in the Claude for Manufacturing plugin is split across files by stage. Preparing the redaction diff at Step 7 draws on `reference/redaction.md`. Building and ranking causal chains and covering the eight disciplines of the 8D, in Steps 3 to 5, draws on `reference/8d-and-candidates.md`. The four computed checks of Step 2 are in `reference/pattern-checks.md`. Step 1 carries the most risk, and `reference/time-alignment.md` is always loaded for it. All four files belong to the `root-cause-capa` skill.